A market-research product runs multiagent sessions on Claude Managed Agents and has one panel for the main agent and another for a subagent. The developer has incremental text working in the main panel and is unsure whether the subagent's panel needs some other mechanism.

The same mechanism serves both. Live previews, which deliver assistant text while the model is still generating, are requested with the `event_deltas[]` query parameter, and both stream endpoints accept it: the session-level stream and each session thread's own stream.

```
GET /v1/sessions/{id}/events/stream?event_deltas[]=agent.message
GET /v1/sessions/{sid}/threads/{tid}/stream?event_deltas[]=agent.message
```

The main panel reads the first endpoint, and the subagent panel reads the second with that subagent's thread ID. `GET /v1/sessions/{sid}/threads` lists a session's threads. The thread endpoints are beta-gated, so a request without the managed-agents beta header gets a 404.